Step 3c, "Verify Data Files," of the S&P Global tear-sheet skill (partner-built plugin in anthropics/financial-services) runs before the document is generated. Claude reads each intermediate data file in a separate read operation and prints a verification summary, with lines such as:

```
financials.csv:      ✓ (36 rows)
relationships.txt:   ⚠ MISSING
```

The check is a soft gate. If a file expected for the current audience type is missing or empty, Claude prints a warning but continues, and the tear sheet handles the gap with "N/A" and section skipping. The warning gives visibility into what data was lost.